**Is the Claude I call through the API just the raw pretrained model? I figured following instructions came naturally from reading so much text.**

It isn't the raw model. According to the evaluation set of the Claude Cookbook guide "Retrieval augmented generation" (July 2, 2024, based on the Claude documentation of that time), the pretrained model underlying Claude is not inherently good at answering questions or following instructions. Pretrained language models are trained on raw text for next-word prediction and need more prompt engineering to be useful. The final version of Claude offered through the API went through additional training, namely fine-tuning and RLHF, which made it more helpful and capable.